**Reach of the Claude Code HIPAA settings file**

`settings-hipaa.json`, deployed as `managed-settings.json`, is the settings file of the HIPAA settings example in the anthropics/claude-code GitHub repository. Its scope goes beyond Claude Code itself. Local sessions in the Code tab of Claude Desktop are governed by it too, and so is Cowork, with the qualification that Cowork follows the file by default.